**No need to bake keys into a custom image**

A weather analytics startup installs a self-hosted Claude Managed Agents server on Kubernetes. Its model gateway takes short-lived tokens, so the server uses the `oauth_exchange` credential supplier and presents a client certificate to the company's assertion callback. An engineer proposes rebuilding the server image with the certificate copied in.

The server chart already has a way to deliver these files. Put the certificate files, along with any client secret, in a Kubernetes Secret, and name that Secret in `server.extensionFiles.secretName`:

```yaml
server:
  extensionFiles:
    secretName: callback-files
```

Next, point `cert_file` and `key_file` in the server's settings at the files' paths under `/run/cma-server/extension-files/`:

```yaml
auth: { type: mtls, cert_file: /run/cma-server/extension-files/client.pem, key_file: /run/cma-server/extension-files/client.key }
```

A client secret follows the same rule: its `secret_file` setting takes a path under that directory.